A technical writer installed a Claude Code mod, an add-on that opens a pane of glossary terms with single-key shortcuts on its buttons. The pane is visible in her terminal, but pressing the keys triggers none of the buttons.

One cause is keyboard focus: a mod's hotkeys do nothing while its pane or band (the mod area above the prompt) lacks focus. She presses Ctrl+X then Tab to give it focus. In fullscreen rendering, she can click the pane or band instead.

The mod's author can spare users that step by opening the pane from a command with this option, so that it takes focus when it opens:

```js
focus: true
```

If focus isn't the problem, the other causes are a collapsed band, another mod's row using the same hotkey, or the VS Code extension, where buttons have no hotkeys.